When several squads should prepare retros the same way and produce on-call handoffs that read alike org-wide, one team's setup can serve them all. That setup includes which tracker and channels to read, which template to follow, and how to tell a discussion theme from a status update. In Claude Cowork this knowledge is held in a customized skill, such as an edited `/tech-debt` from the Engineering plugin, and the way to spread it is to share the skill with teammates.